**Separating tool names with a Chinese, Japanese or Arabic comma**

Someone typing in Chinese, Japanese or Arabic may enter a comma from that script instead of the ordinary ASCII one, producing a list like `Write，Edit`. Claude Code 2.1.359 (January 5, 2027) added support for those three kinds of comma, so that text reads as two tool names. The lists that gained this support are `disallowedTools` lists.